**I noticed Claude Mythos 5.2 has a Bedrock model ID. Does that mean anyone with an AWS account can try it?**

No. Claude Mythos 5.2 (`anthropic.claude-mythos-5-2`) and Claude Mythos 5.1 (`anthropic.claude-mythos-5-1`) both have limited availability on Amazon Bedrock. Only organizations verified through Anthropic's verification programs can use them. The Cyber Verification Program is one such program, described at `https://support.claude.com/en/articles/14604842`.

For a verified organization, the call on the `bedrock-runtime` endpoint uses an inference profile ID, which is a routing prefix, a period and the base ID. Claude Mythos 5.2 takes the `global`, `us` and `eu` prefixes, and Claude Mythos 5.1 takes `global` and `us`.